**How Sealed Safety Data is encrypted in your bucket**

*Q: We use customer-owned storage plus CMEK on Claude Platform. If we disable the CMEK but the bucket's key stays active, can Anthropic still read the Sealed Safety Data stored there?*

Not once the customer-managed key (CMEK) has stopped working. Sealed Safety Data gets two layers of encryption in this setup. Anthropic first encrypts the content under your customer-managed key and then writes it to your bucket. Your storage service encrypts the resulting object a second time, under the bucket's key. After the customer-managed key stops working, Anthropic can't decrypt that stored content, and the state of the bucket's key makes no difference. Allow for a delay: Anthropic loses the ability to decrypt within about an hour of your disabling the key.